A beekeeping supply shop wants Claude to answer questions about hive equipment, and its Java developer expects to assemble a request body and parse the reply himself. The Anthropic Java SDK replaces both chores with one pattern in three steps: build an instance of a `Params` class, hand it to the matching client method, and get the response back deserialized into an instance of a Java class.

For Messages, the params class is `com.anthropic.models.messages.MessageCreateParams`, the method is `client.messages().create(...)`, and the result is a `Message`.

```java
import com.anthropic.client.AnthropicClient;
import com.anthropic.client.okhttp.AnthropicOkHttpClient;
import com.anthropic.models.messages.Message;
import com.anthropic.models.messages.MessageCreateParams;
import com.anthropic.models.messages.Model;

AnthropicClient client = AnthropicOkHttpClient.builder().fromEnv().build();

MessageCreateParams params = MessageCreateParams.builder()
    .maxTokens(1024L)
    .addUserMessage("What does a queen excluder do?")
    .model(Model.CLAUDE_OPUS_5_6)
    .build();

Message message = client.messages().create(params);
```

The SDK requires Java 8 or later.